A Python developer building a web crawling agent switched to `AsyncAnthropic` and decorated the crawl function with `@beta_async_tool`. He expected Claude to carry on talking during a five-minute crawl, but Claude still sees nothing until the crawl returns.

Those two names concern async functions in Python application code. The async tools feature of the Claude Messages API is unrelated to them, despite the shared word.

Async tools work through the conversation. The application answers the crawl call right away with a `tool_result` block whose `status` is `"running"`, and it sends another `tool_result` block for the same call once the crawl is done. It also declares the wait tool in `tools`, which Claude calls when it has nothing else to do or say. With this in place, Claude can use other tools or answer the user during the crawl.